**Decision Guide: Choosing a Deck Skill in Presentations & Slides Design - Automations.app**

The Claude marketplace plugin Presentations & Slides Design - Automations.app includes several skills that are each built around one type of business deck. The questions below match a need to a skill, using the descriptions in the plugin's listing.

**Is the deck a review for executives or a board?** The matching skill is `executive-board-update-deck`. The listing says it prepares concise executive and board review presentations, and it names three ingredients: decision-focused metrics, risks and follow-through.

**Is the deck a pitch to investors?** Choose `pitch-deck-story`. It can build a new investor pitch deck or revise an existing one. The listing describes the result as having a coherent proposition, evidence, market, business model, milestones and a precise ask.

**Does the deck set out a marketing plan or a campaign?** That is the job of `marketing-strategy-deck`, which creates actionable marketing strategy and campaign presentations. The listing says these are grounded in four things: audience, objectives, channel choices and measurement.

**Does the deck explain where a product is going, or whether a release is ready?** Use `product-roadmap-deck`. It creates slides for product strategy, roadmaps and release readiness, and the listing says those slides show dependencies, milestones, tradeoffs and honest commitments.

Milestones appear in two of these descriptions, so that word alone does not decide the choice. In `pitch-deck-story` they sit beside the market, the business model and the ask. In `product-roadmap-deck` they sit beside dependencies, tradeoffs and commitments.